**What a Claude pull request review costs and how long it takes**

Twenty minutes is the average time for Claude's agents to finish reviewing a GitHub pull request. Price isn't flat: a larger or more complex pull request costs more to review than a small, simple one. The charge goes to usage credits, which are billed separately, so the plan's included usage is left untouched. These terms belong to Code Review for Claude Code, available on Team and Enterprise plans without zero data retention.